**`speed` and the other system-tier changes**

Changing `speed` between Claude API requests keeps the tools cache and invalidates the system and messages caches. Turning web search on or off has that same effect, as does toggling citations or editing the top-level system prompt content. The prompt cache is layered as tools, system and messages, and a change invalidates its own layer plus the ones below. All four of these changes act at the system layer, which is why cached tool definitions remain usable.